**Decision guide: document a tool's limits or extend the tool?**

Feedback from an evaluation agent can point to missing documentation or to missing functionality. The sample report in the Claude Cookbook "Tool evaluation" notebook (September 10, 2025; Python agent loop set to `claude-sonnet-4-6`) contains both kinds for a `calculator` tool.

**Add syntax examples when the tool can do the job but the agent guesses the wrong form.** Exponentiation worked with `**`, yet the agent tried `^` and the calculator rejected it. The agent's advice was to list the supported operators (`**`, `/`, `*`, `+`, `-`) and show proper syntax in the tool description.

**Describe the limits when the agent discovers them through failure.** The calculator had no description of its capabilities and limitations, and the agent said that knowing the unsupported functions beforehand would have been helpful.

**Extend the tool when the agent must do the work elsewhere.** Several workarounds in the report signal this case:

| Workaround observed | Improvement the agent proposed |
|---|---|
| Rounded results manually | `round()`, or a decimal precision parameter |
| Took a square root with `**0.5` | `sqrt` |
| Split a standard deviation into basic arithmetic steps | `sum()`, `mean()`, `std()`, variable assignment and multi-line operations |
| Used log10(3.5) ≈ 0.544 to reach a pH of 4.46 | `log` |

The agent also suggested `exp`, `math.floor()` and `math.ceil()`.

**Consider a specialized calculation when one operation is common.** The feedback named standard deviation and pH as candidates for dedicated tools or functions.

The options can be combined, and the agent's sphere, standard deviation and pH feedback each asked for documentation and new functions together.